**`CLAUDE_CODE_IDLE_COMPACT_MIN_TOKENS`**

`CLAUDE_CODE_IDLE_COMPACT_MIN_TOKENS` sets the context size, in tokens, at which Claude Code's idle compaction applies to a conversation. The default is `200000`. It accepts a positive whole number and ignores anything else. Values below `100000`, the lowest threshold, are raised to `100000`. Idle compaction is on by default for conversations that meet its conditions, and setting `idleCompaction` to `false` turns it off. The variable requires Claude Code v2.1.290 or later.

```bash
export CLAUDE_CODE_IDLE_COMPACT_MIN_TOKENS=150000
claude
```